**Help desk reply: "Can our script raise the default limit for everyone?"**

*Ticket:* We run a Claude Enterprise organization and want a script that lifts the spend limit for a whole seat tier. If that fails, we would like to delete the tier's limit by ID.

*Reply:* Neither operation is available through the Spend Limits API. Default limits at the seat-tier, group and organization levels are configured in claude.ai settings. `POST /v1/organizations/spend_limits` cannot set those defaults, and `DELETE /v1/organizations/spend_limits/{spend_limit_id}` cannot remove their rows. For a change that covers the entire tier, go to claude.ai settings.

What a script can manage is the per-user override, meaning a limit that belongs to one named member. If a handful of people need more room, give each of them an override with the Python SDK:

```python
import anthropic

client = anthropic.Anthropic()

for user_id in ["user_01AbCdEfGh", "user_01JkLmNoPq"]:
    override = client.beta.organization.spend_limits.set(
        scope={"type": "user", "user_id": user_id}, amount="75000"
    )
    print(user_id, override.id)
```

The scope's `type` has to be `"user"`, since the endpoint takes no other type. Write `amount` as a string in minor currency units; `"75000"` is $750.00 for USD.

Save the printed IDs. Passing one to the `DELETE` endpoint removes that member's override, and the member then returns to any seat-tier, group or organization default that they inherit.

Check your key before running anything. These endpoints require an Enterprise Admin API key, and setting or deleting an override needs the `write:spend_limits` scope, as do approving and denying increase requests. A key with only `read:spend_limits` can retrieve a spend limit and list or retrieve increase requests, but it cannot change a limit.